Imagine that trial summaries from Claude Opus 5.6 come back too long, too dense with legal terms, and too deep in individual clauses for the people who will read them. All three qualities can be steered: the model can be guided to be less verbose, to include less technical terminology, and to give a higher-level view. The opposite adjustments are available as well. In each case the thing to edit is the summarization prompt sent through the Claude API.